**Asking the user for input in the middle of a tool call**

Sometimes a tool on an MCP (Model Context Protocol) server is already running in Claude when it needs something from the person in the conversation. A server on specification version 2026-07-28 can request that input during the call by presenting either a form or a link. The feature is named MCP elicitation, and it is subject to limits a developer should review.